Live conversations complicate a migration from Claude Sonnet 5.5 or Claude Haiku 5.5, since Claude Sonnet 5.6 also checks that nothing before those models' thinking blocks has changed. If such a conversation contains an edit, or one has to be made, it can stay on its current model until it is over. Alternatively, it can move and have the Messages API discard the blocks that fail. That route may increase output tokens and is meant as a temporary measure. It needs the `thinking-binding-controls-2026-08-01` beta header, with `prefix_mismatch_behavior` set to `"drop_block"` for the rest of the conversation.